**I pull metrics into Claude Code from an MCP server and end up squinting at numbers. Can it draw charts for me, or do I need to install something?**

Claude Code can now do this through easel, a new mod that comes built in. Easel adds two things. First, you can ask Claude Code directly for a chart. Second, when an MCP server returns metrics results, you can see charts displayed under those results. The second case fits your situation, since your numbers already come from an MCP server. Easel is a built-in mod of Claude Code rather than a separate add-on.